**Saving each Claude Code request body to a directory**

When you want a copy on disk of every request that Claude Code sends during a Claude Agent SDK run, choose a directory and enable raw request logging. The saved bodies let you read the system reminders, the context Claude Code inserts into the conversation and keeps out of the messages your code receives. The variable that controls this is `OTEL_LOG_RAW_API_BODIES`, and its value is `file:` followed by the directory:

```text
OTEL_LOG_RAW_API_BODIES=file:<dir>
```

Replace `<dir>` with your chosen location, and each request body is written there.